# Pre-launch checklist for a product that uses Claude web fetch

Web fetch is the Claude Platform tool that retrieves webpages and PDFs from given URLs. Confirm each item before release.

- [ ] **One domain list, not two.** The tool definition uses `allowed_domains` or `blocked_domains`. They cannot be set together. On Claude Managed Agents, the list belongs on the agent toolset's `web_fetch` entry.
- [ ] **Content cap on Managed Agents.** That same `web_fetch` entry takes `max_content_tokens`, which truncates fetched text at an approximate limit and leaves PDFs untouched.
- [ ] **Caching left on unless there is a reason.** `use_cache` defaults to `true`, which allows cached content. Turning it off makes fetches slower, so limit that to rapidly changing sources and explicit user requests for fresh content.
- [ ] **Tool version matches the cache setting.** `use_cache` requires `web_fetch_20260309` or a later version such as `web_fetch_20260318`. Microsoft Foundry deployments hosted on Azure have no cache bypass. A Messages API request that bypasses the cache includes:

```json
{
  "tools": [
    {
      "type": "web_fetch_20260309",
      "name": "web_fetch",
      "use_cache": false
    }
  ]
}
```

- [ ] **Oversized PDFs handled.** When a fetched PDF would take the request beyond the PDF page or size limits, the `web_fetch_tool_result` reports the `content_too_large` error code. Images and PDFs from earlier in the conversation use up those limits, so a retry without them can work.
- [ ] **Citation display settled.** Output shown to end users as is should include citations to the original source. Where the product reprocesses the output or mixes it with its own material, the legal team should be consulted on how citations are displayed.